**Constructing and driving a bounded tool runner in C#, Java, and Go**

A tool runner, available in beta in these three SDKs, needs the same ingredients everywhere: the initial request, the tools that Claude may call, and optionally a cap on iterations that bounds the loop. The SDKs place these ingredients differently and expose the loop differently. The examples use Claude Opus 5.6 and a weather tool defined elsewhere.

In C#, `ToolRunner` takes the request, a separate tool list, and the named argument `maxIterations`. The result is consumed with `await foreach`.

```csharp
var runner = client.Beta.Messages.ToolRunner(
    new MessageCreateParams
    {
        Model = Model.ClaudeOpus5_6,
        MaxTokens = 1024,
        Messages = [new BetaUserMessageParam { Content = "How warm is Denver?" }],
    },
    [getWeatherTool],
    maxIterations: 10
);
await foreach (var message in runner) { /* inspect message */ }
```

Java nests two builders. The tool joins the inner message parameters through `addTool`, the cap sits on the outer builder as `10L`, and the `BetaToolRunner` works in an enhanced `for` loop.

```java
BetaToolRunner runner = client.beta().messages()
    .toolRunner(ToolRunnerCreateParams.builder()
        .initialMessageParams(MessageCreateParams.builder()
            .model(Model.CLAUDE_OPUS_5_6)
            .maxTokens(1024)
            .addUserMessage("How warm is Denver?")
            .addTool(getWeather)
            .build())
        .maxIterations(10L)
        .build());
for (BetaMessage message : runner) { /* inspect message */ }
```

Go puts the tool slice first and wraps the request in `BetaToolRunnerParams` beside `MaxIterations`. The caller advances it with `NextMessage(ctx)`, checks the error, and treats a `nil` message as the end of the conversation.

```go
runner := client.Beta.Messages.NewToolRunner(
	[]anthropic.BetaTool{getWeather},
	anthropic.BetaToolRunnerParams{
		BetaMessageNewParams: anthropic.BetaMessageNewParams{
			Model:     anthropic.ModelClaudeOpus5_6,
			MaxTokens: 1024,
			Messages: []anthropic.BetaMessageParam{
				anthropic.NewBetaUserMessage(anthropic.NewBetaTextBlock("How warm is Denver?")),
			},
		},
		MaxIterations: 10,
	},
)
for {
	message, err := runner.NextMessage(ctx)
	if err != nil {
		log.Fatal(err)
	}
	if message == nil {
		break
	}
}
```